`settings` is an option of `query()` in the TypeScript Agent SDK, typed `string | Settings` and `undefined` by default. It accepts three forms: an inline settings object, a path to a settings file, or an inline JSON string. Whichever form you pass populates the flag-settings layer in Claude Code's settings precedence order. The values are not fixed for the life of the session, because `applyFlagSettings()` changes them at runtime.

```typescript
import { query } from "@anthropic-ai/claude-agent-sdk";

const result = query({
  prompt: "Review this project",
  options: { settings: "./agent-settings.json" },
});
```